It has been a busy two weeks at Priya's dog grooming shop: one groomer started midway through, a bather left, and the receptionist is away. Priya wants each of them paid correctly.

The payroll-prep skill in Anthropic's Small Business plugin tells Claude to pull the active employee list, compare it to the last run, and handle each change:

- **New hire mid-period:** confirm the start date and that hours before it are excluded.
- **Termination:** confirm the final date, any unused PTO (paid time off) payout if owed, and whether a final check has different timing under state rules.
- **On leave:** confirm whether the leave is paid or unpaid and whether PTO is being drawn.

Claude works through these confirmations for the new groomer, the departed bather and the receptionist.